**Taking a tool away after checkout**

Sofia's travel agent can change seat assignments while a customer plans a trip. After payment, that ability should end, though the chat continues. Her current fix is a line of text asking the model to stop using the seat tool.

The Claude beta Messages API offers a direct way: a `tool_removal` block (`BetaRequestToolRemovalBlock`, `type: "tool_removal"`). It is a mid-conversation directive that withdraws a tool, which is no longer offered to the model from that point in the conversation onward.

The block's `tool` field references the target by name. That target can be a single tool or an MCP toolset (a group of tools from one MCP server), and it must be declared in the request's `tools` or defined earlier in `messages`. Sofia places the block in the message content at the point where payment completes, referencing her seat-change tool.